A developer at a fintech startup runs Claude Opus 5 at extra-high effort and worries that moving to Claude Opus 5.5 at medium effort would cost accuracy. She looks for someone who has measured that comparison.

Optiver, a global trading firm, measured it on the 88-question exam it gives trading interns, taken five times at each effort level without tools. Effort is the setting that governs how much a model reasons, checks, and explores before answering. According to Anthropic's article "How to evaluate new models," Optiver found that Opus 5.5 at medium effort scored 75.7%, against 75.0% for Opus 5 at extra-high effort. Opus 5.5 used 53% fewer output tokens, about half the reasoning budget. The result comes from Optiver's exam on market mechanics, derivatives pricing, and risk and hedging, so she would run the same comparison on her own tasks.